**Placing search words in an MCP tool description**

Words that sit deep in a long Model Context Protocol (MCP) tool description don't count when Claude looks for a deferred tool in Claude Code. Anything beyond the shorter description limit, 4,096 characters by default since v2.1.296, is left out of the comparison with Claude's query. The terms Claude is likely to look for therefore go early in the text, where the matching step of tool search reads them.